The second address for the BAA acceptance record is an optional extra recipient on Claude Models on Google Cloud (Anthropic managed). BAA stands for Business Associate Agreement, and Anthropic emails the record of accepting it to the account setup address. You may add one more address, provided you enter it before accepting and it's in the same domain as the setup address. An account whose setup address uses a public email provider can't add one.